A freelance media buyer, Owen, has to quote a client for a batch of multi-clip videos with one consistent narrator. He wants to know which method costs less and finishes sooner.

The QuickDesign skill's voice-continuity reference compares two routes. A pipeline of voice cloning, text-to-speech (TTS) and lipsync costs about 2x the alternative, with roughly 330 wasted credits per video going to clone, TTS and lipsync, and takes about 12-15 minutes of wall time. Passing segment 1's audio to Seedance 2.0 R2V (reference-to-video) through `audio_urls`, the QuickDesign CLI's `--reference-audio` flag, takes about 6-8 minutes. By the reference's estimate, that route costs roughly N times one R2V generation for N segments, with no extra orchestration, so Owen can price a three-segment video at about three R2V generations.